Lukas is the platform engineer for a large analytics codebase. He wants several AI helpers to make one sweeping change across many modules at once, but he worries that helpers sharing one folder will overwrite each other's edits.

Claude Code subagents, the helper agents that a session launches, can run in isolated worktrees, meaning separate working directories for the same repository. This is especially powerful for large batched changes. The switch is one line, `isolation: worktree`, in the agent's frontmatter, the settings block at the top of its definition file:

```
# .claude/agents/worktree-worker.md
---
name: worktree-worker
model: haiku
isolation: worktree
---
```

Here `name` is `worktree-worker`, `model` is `haiku`, and `isolation: worktree` provides the isolated worktree. Once the file exists, Lukas can ask Claude in plain language to launch parallel agents with worktree isolation.